For debugging a Windows application that uses the Zoom Video SDK, the SDK can write logs to `%APPDATA%\ZoomVideoSDK\logs\`. The common-issues guide in the partner-built Zoom plugin (anthropics/knowledge-work-plugins) enables them with two assignments, one that switches logging on and one that sets a file prefix, `zoom_video_sdk` in its example:

```cpp
params.enableLog = true;
params.logFilePrefix = L"zoom_video_sdk";
```

Here `params` is a variable of type `ZoomVideoSDKInitParams`.